For Claude Sonnet 5.5 to see the full notes it wrote between tool calls, a Claude API client must return the whole assistant turn with certain blocks untouched. The client itself sees only a summary of each note, but passing the block back restores the entire text for the model. This applies under the `between_tools` setting (no up-front thinking), where notes longer than one or two sentences arrive as `thinking` blocks.